During a coding workshop, a student named Tomás sees that Claude Code can report usage data and asks the instructor, out of curiosity, whether those reports carry the script he is writing, the names of his folders, or the shell commands that ran.

They do not. Claude Code's telemetry events don't include user data like code, file paths, or Bash commands.

If Tomás would still rather send none, the environment variable `DISABLE_TELEMETRY` opts out when it holds any non-empty value:

```bash
export DISABLE_TELEMETRY=1
claude
```

Two side effects come with it. The variable also disables feature-flag fetching, and changing its value to `0` or `false` still opts out, so telemetry returns only after the variable is unset.